Comparing usage of claude.ai chat, Claude Code and Claude Design inside a Claude Enterprise organization depends on the per-product breakdown being enabled; while it is not, the relevant fields are missing from the response altogether. When present, each of these products has active user counts for the day, a rolling 7 days and a rolling 30 days. Get Activity Summaries (`GET /v1/organizations/analytics/summaries` in the Claude API, `read:analytics` key) names them with a product prefix, as in `chat_weekly_active_user_count`, `claude_code_daily_active_user_count` and `claude_design_monthly_active_user_count`.